During a long afternoon of bookkeeping, Wen glances at the frog on her desk gadget several times and notices that he does not always do the same thing. Sometimes he blinks, and sometimes he glances aside. She asks whether something is wrong with the device.

The variety is intended. Her gadget is the ESP32 desk pet from Anthropic's claude-desktop-buddy repository, running the bufo character pack, a set of fifteen frog GIFs with a manifest mapping them to the pet's seven states. One of those states is idle, and the bufo pack gives it nine variants. The purpose is to let the home screen rotate through different blinks and glances instead of looping one clip. What Wen sees is the home screen moving among those nine idle animations.